**Briefing: running one commerce agent across many teams**

**The situation.** In a commerce enterprise, teams such as search, checkout, pricing, and customer care all contribute to the same agent. Anthropic's commerce agents guide (Ali Shazal and Matthew Koen, September 2, 2026) points out that an agent, unlike a service, has no strict module boundary to protect one team's work from another's. A change from the pricing team shares a context window with checkout.

**The fix to avoid.** Splitting the system into one subagent per business unit is tempting. The guide recommends against it for quality reasons and offers a process for de-risking multi-team collaboration instead.

**Who owns what.** Ownership follows the systems. Each tool and each skill (a procedure the agent learns) has a single owner team. Pricing, for example, owns the promotion tools and the pricing skill, while care owns the order and returns tools and the customer-care skill. The shared prompt has one platform-level owner for its common parts and a domain owner for the domain-specific section.

**How it is released.** The agent is one deployment unit, so a bad change reaches every user at once, and the guide wants it inside the release calendar. Prompt and skill changes go to a canary cohort first. A switch turns off one skill without a deploy. The agent is frozen ahead of peak periods as other systems are.

**What the work consists of.** The authors say most of what they describe is not about the model. Tools call systems the business already runs, skills encode procedures it already follows, evals are the product requirements doc written as tests, and the harness (the code around the model) enforces policy. On that basis, a better model can be adopted as a config change with an eval sweep.